Iteration, as Claude Academy's Teaching AI Fluency course uses the term in assignment design, means building opportunities for refinement into an assignment. Those opportunities showcase a student's growth. It is one of three key principles in the lesson "Designing assignments for AI Fluency," where it appears together with authenticity and pedagogical transparency.